**Q: We disabled keyless sign-in in Claude Console an hour ago, but some developers are still using Claude Code without an API key. Shouldn't they have been cut off immediately?**

No, existing sign-ins don't end the moment you turn off **Allow signing in to apps without an API key**. Most keyless Claude Code sign-ins end within eight hours, and some last longer than that. To move a developer to an API key sooner, have them log out and back in:

1. Run `/logout` at the Claude Code prompt. If `ant auth login` created the sign-in, run `ant auth logout` instead.
2. Run `/login` and choose **Create an API key**.